**Q: Is there a web console where I can push Claude Code plugin policy? And can any admin on our team edit it?**

The web route is called server-managed settings. On claude.ai, go to **Organization settings > Claude Code > Managed settings** (claude.ai/admin-settings/claude-code) and enter the plugin keys there as JSON. These are keys such as `extraKnownMarketplaces`, which registers a plugin catalog, and `enabledPlugins`, which names the plugins to install and enable.

Setting them requires an Owner role in your Claude organization, so check who holds that role before you plan the rollout. Server-managed settings are the recommended choice for a Claude for Teams or Enterprise organization on claude.ai whose devices aren't all under MDM.